**`auto_stop` on the work poller**

`auto_stop` (TypeScript: `autoStop`; Go: `AutoStop`) controls whether the work poller posts a stop signal for each work item once your loop body finishes with that item. The work poller is the SDK helper that polls the queue and hands your code each claimed session for self-hosted sandboxes in Claude Managed Agents, a beta feature. The option defaults to `true` (Python: `True`). To turn it off, pass `False` in Python, `false` in TypeScript, or `param.NewOpt(false)` in Go.